**I've always estimated 750k words per million tokens. Does that hold for a model like Claude Opus 4.8?**

That estimate belongs to older models. A tokenizer is what splits text into tokens, and the current one was introduced with Claude Opus 4.7. On it, 1M tokens corresponds to roughly 555k words or 2.5M Unicode characters. Models before Claude Opus 4.7 fit about 750k words into 1M tokens.

For Claude Opus 4.8, with its 1M-token context window, plan around the 555k figure. A 700k-word collection would seem to fit under your old rule, but it exceeds the estimate for the current tokenizer. Both numbers are approximations, so leave some margin when your input comes close to the limit.